The code execution tool in the Claude API automatically supplies Claude with two capabilities once it is added to a request. The first is Bash commands, meaning shell commands for system operations. The second is file operations, which let Claude create, view, and edit files directly, including files of code that it writes. Claude can mix the two in any combination within a single request.